The "My Segments" tab in the Common Room product has a counterpart that Claude can fetch through the partner-built Common Room plugin. It is a list covering every segment owned by the signed-in user, with two values per entry: a name and a segment ID. That list arrives alongside the user's profile as part of the `Me` object, Common Room's representation of whoever is currently authenticated.